**Q: Is instant compaction always instant? What if the context fills before the summary is done?**

It is instant only when the session memory (the pre-built conversation summary) already exists. The Claude Cookbook's Python class `InstantCompactingChatSession` includes two safety steps at the start of `compact()`, shown here without their print and timing lines:

```python
if self.session_memory is None:
    if self._update_thread is not None and self._update_thread.is_alive():
        self._update_thread.join(timeout=30.0)
    if self.session_memory is None:
        self.session_memory = self._create_session_memory(self.messages)
        self.last_summarized_index = len(self.messages)
```

A background thread that is still running gets up to 30 seconds to finish. If memory is still missing, the method creates it synchronously through a Claude API call, so the user waits for that compaction. This path normally shouldn't be reached, because the memory is built proactively at a lower token threshold.